Before building anything larger, Rafael wants to try one request from his terminal: turn on his company's workload identity federation rule for a staging workspace and look at the reply. The Claude API's Add Federation Rule Workspace endpoint does this, and curl is enough:

```bash
curl https://api.anthropic.com/v1/organizations/federation_rules/$FEDERATION_RULE_ID/workspaces \
    -H 'Content-Type: application/json' \
    -H 'anthropic-version: 2026-10-21' \
    -H "Authorization: Bearer $ANTHROPIC_API_KEY" \
    -d '{
          "workspace_id": "wrkspc_01AbCdEfGhJkLmNpQrStUvWx"
        }'
```

He sets `FEDERATION_RULE_ID` to the rule's ID and replaces the sample `workspace_id` with the staging workspace's tagged ID. Despite its name, the variable `$ANTHROPIC_API_KEY` must hold an OAuth access token with the `org:admin` scope, obtained from `ant auth login --scope org:admin` or from a workload identity federation rule. An Admin API key in that header is not accepted. A successful call returns status 200 with a `FederationRuleWorkspace` object.